Every workload at a greenhouse-automation vendor inherits a shared list of hosts that bypass the corporate proxy. When a developer routes the company's Helm-installed MCP tunnel in Claude Enterprise through that HTTP forward proxy, the diagnostic output never mentions the proxy at all.

The diagnostic is the tunnel client's `doctor` command, which shows how the client connects to Anthropic. If a `relay.anthropic.com` hostname lacks a `path` line naming the forward proxy, there are two things to correct. The proxy's address must be set for the tunnel client itself, which on Helm means under `tunnel.client.extraEnv`. Any `NO_PROXY` entry that matches the hostname must also be removed, so the inherited bypass list needs a close read.

The developer then applies the change, waits for the rollout to finish with no old pod left, and reruns `doctor` on each pod. Until it passes, the direct route stays open.